**Q: Our analysts already write SQL all day. Isn't having Claude turn plain English into SQL only useful for people who can't code?**

No, it helps both groups, for different reasons. Text to SQL means converting a question written in natural language into a structured SQL query. The Claude Cookbook guide "Text to SQL with Claude" lists accessibility and efficiency as separate benefits.

Accessibility is the case you have in mind: non-technical users can query databases without knowing SQL syntax, which makes data easier to reach within an organization. Efficiency is the case for your team: data analysts and data scientists can prototype queries quickly by describing what they want in natural language. A single Text to SQL system built on Claude can therefore serve a colleague who has never written SQL and an analyst who wants a fast first draft.